# Three maintenance tasks for a Docker MCP tunnel, compared

The `/create-docker-mcp-tunnel` command in the mcp-tunnels plugin sets up a local Anthropic MCP tunnel, which lets Claude call a private MCP server through two containers: cloudflared (the outbound tunnel agent) and mcp-proxy (the proxy that handles inner TLS and routing). Once it runs, three routine changes each take effect differently.

| Task | What you change | How it takes effect |
|---|---|---|
| Token rotation | **Rotate token** in the Claude Console, then `TUNNEL_TOKEN` in `.env` | `docker compose up -d cloudflared` |
| Certificate renewal | Re-sign with the same CA and replace `data/tls.crt` | The proxy polls and reloads it, with no restart |
| Config change | The proxy's `config.yaml` | `docker compose restart mcp-proxy`, always |

Rotation is abrupt: the old token becomes invalid immediately after **Rotate token** is chosen. Renewal follows a calendar, since the server certificate is valid for 90 days, and the CA registered in the Console stays the same. Config edits are the case that can seem to do nothing. The proxy hot-reloads only `tls.cert_file`, and `docker compose up -d` alone does not recreate it when just the contents of a file differ.

The token being rotated lives in `$DIR/.env`, where `$DIR` is the deployment directory. The command has Claude close by reminding the user that it is a live secret (chmod 600, gitignored) and by summarizing the deployment directory, routes, tunnel domain and exact URL at which Claude reaches the server. As the setup is for local testing, Claude also points to "Deploy with Docker Compose" or "Deploy with Helm" for a hardened or programmatic-access deployment.